Jeff Rubin, Syracuse University's Chief Digital Officer, told Anthropic that he set the university's aim for AI early on: "we're not just going to adopt AI. We're going to equip our people to use AI effectively." In practice, he said, this meant giving everyone at Syracuse access to Claude. He compared the approach to the way the university already provides Microsoft Office.